Marcus, a support team lead, knows his integration simply as "Slack". When he has to authorize it again for a Claude Code session that he controls from his phone through Remote Control, he isn't sure what to type as its name.

In Claude Code, the name of a claude.ai connector starts with `claude.ai`. The Slack connector is therefore called `claude.ai Slack`, and Marcus should use that whole name, prefix included. The two commands that take it write it differently. In a terminal on the machine running the session, `claude mcp login` takes the name in quotes:

```bash
claude mcp login "claude.ai Slack" --no-browser
```

To reconnect the connector in a session that is already running, `/mcp reconnect` takes the same name without quotes:

```text
/mcp reconnect claude.ai Slack
```